**Comparison: the two file read-backs in earnings-preview-single**

S&P Global's earnings-preview-single skill, published in Anthropic's financial-services GitHub repository, has Claude read its working files from `/tmp/earnings-preview/` twice, once in Phase 6 and again in Phase 7. Both reads use the bash `cat` command, but they differ in purpose and rules.

| | Phase 6 | Phase 7 |
|---|---|---|
| Title | Verification & Calculations | Generate the HTML Report |
| Status | Mandatory | Blocking prerequisite before any HTML is written |
| Purpose | Calculate from clean file data instead of compressed conversation context | Have each file's contents individually loaded and visible in the conversation |
| Files read | 10 | 11 |
| Call rule | `cat` commands | One separate bash tool call per file, never combined |

The ten data files common to both phases are company-info.txt, transcript-extracts.txt, financials.csv, segments.csv, prices.csv, peer-eps.csv, peer-market-caps.csv, consensus-eps.csv, kensho-findings.txt and earnings-dates.csv. The eleventh, calculations.csv, is written at the end of Phase 6 and so joins only the second read.

The Phase 7 read is followed by a status message to the user in a fixed format. It opens like this, with text files counted in lines and CSV files in rows:

```
--- DATA FILE VERIFICATION ---
1. company-info.txt        ✓ loaded ([N] lines)
2. transcript-extracts.txt ✓ loaded ([N] lines)
3. financials.csv          ✓ loaded ([N] rows)
```

The list continues through all 11 files. Should any of them turn out missing or empty, the skill directs Claude to halt, name the failed file for the user, and hold off on the report.